Most of Daniel's workday at a small payroll startup disappears into the shared sales mailbox, where prospects keep asking nearly identical questions. John Albert, a business development rep at Anthropic, described the same problem in an August 7, 2026 article about his team's use of Claude. After joining Anthropic he took over its sales inbox and spent around 5 hours per day answering inbound prospects by hand, often on the same or similar product questions, while also managing his own book of business. Albert said much of that work is now set up as skills and scheduled tasks in Claude. The emails are not sent automatically: Claude prepares personalized customer emails as drafts, and Albert reviews and customizes each one before it goes out.